A hobbyist is sketching a bot that lets her say yes or no to Claude Code's tool requests from a chat app, and she wonders how Claude Code knows which request a "yes" belongs to.

Permission relay in Claude Code channels answers that with an ID. A channel is an MCP server bridging outside systems and a session. The loop has four steps:

1. Claude Code generates a short request ID and notifies her server.
2. Her server forwards the prompt and the ID to the chat app.
3. She replies with a yes or no plus that ID.
4. Her inbound handler parses the reply into a verdict, which Claude Code applies only if the ID matches an open request.

Channels are in research preview; Team and Enterprise organizations must enable them. Her bot must authenticate senders before it relays approvals.